**Q: I assumed generating and listing Zoom Phone common area activation codes use the same URL, with POST for one and GET for the other. Is that right?**

No, the two paths differ by one letter. The Phone API reference in the partner-built Zoom plugin (in Anthropic's knowledge-work-plugins repository) shows a singular path for generating codes and a plural path for listing them:

```
POST /phone/common_areas/activation_code    Generateactivationcodesforcommonareas
GET  /phone/common_areas/activation_codes   listActivationCodes
```

You generate activation codes for common areas by sending POST to `activation_code`, and you list them by sending GET to `activation_codes`. The operation IDs, Zoom's OpenAPI names for these calls, are styled differently too: `Generateactivationcodesforcommonareas` capitalizes only its first letter, while `listActivationCodes` uses camel case.